An office manager at a landscaping company wants to ask plain questions about unpaid bills and recent bank movements without clicking through several screens. He also wants to know how much of the company's books an assistant would see when acting under his login.

The Pennylane connector for Claude fits this need. It lets a user ask Claude about Pennylane data such as invoices, bank transactions, the ledger, financial statements and VAT. Two limits define what Claude gets. The access is read-only, so Claude can look at records without changing them. It also covers only the data that the signed-in user can already see in Pennylane. If the office manager can view supplier invoices in Pennylane himself, he can ask Claude about them. Records outside his own view in Pennylane stay outside Claude's reach as well.